**`Content-Type` and `anthropic-version` in count_tokens calls on cloud platforms**

`Content-Type: application/json` and `anthropic-version: 2026-10-21` are two headers shared by Anthropic's curl examples for Claude's beta count_tokens endpoint on four platforms: Amazon Bedrock, Claude Platform on AWS, Google Cloud (Anthropic managed) and Microsoft Foundry. The first declares that the body is JSON, and the second carries the version value `2026-10-21`.

```bash
-H 'Content-Type: application/json' \
-H 'anthropic-version: 2026-10-21'
```

The Google Cloud (Google managed) example is different: it puts `"anthropic_version": "2026-10-21"` in the request body and sends no `anthropic-version` header.